**Q: Which kinds of company content does the enterprise-search plugin trust most?**

The knowledge-synthesis skill in Anthropic's enterprise-search plugin (anthropics/knowledge-work-plugins) includes an authority scale that rates source types as one input to confidence. At the top is an official wiki or knowledge base, rated highest because it is curated and maintained. Two types are rated high: final versions of shared documents, since they were intentionally published, and email announcements, since they are formal communication. Meeting notes come a step below at moderate-high, with the caveat that they may be incomplete. The high rating for shared documents applies to final versions, and drafts sit much lower on the scale.